Domain claiming is an optional step in Claude Enterprise, and it is separate from verifying a domain. When an organization turns claiming on, the personal accounts on its verified domain are moved into the organization. Three things must be in place first: restricted organization creation, enforced single sign-on (SSO), and provisioning through either SCIM (System for Cross-domain Identity Management) or Just-in-Time (JIT). Claiming cannot be reversed.